Amara is preparing a workshop on how MCP change notifications differ before and after the 2026-07-28 revision, and she doesn't want to write two demo servers. The MCP Inspector repository ships composable test servers, each started from a JSON config, that cover both protocol eras. With the repo cloned and the test servers built, she runs these from the repo root:

```bash
# legacy era (before 2026-07-28)
node test-servers/build/server-composable.js --config test-servers/configs/subscriptions-legacy-http.json

# modern era (2026-07-28)
node test-servers/build/server-composable.js --config test-servers/configs/subscriptions-modern-http.json
```

Each server prints its URL on stderr, and Amara adds that URL in the Inspector with the matching Protocol Era. She uses the printed URL because a busy port makes the server bind the next free one. The legacy config also serves an `update_resource` tool, so she can drive the notification round-trip herself in front of the class.